**Worked example: the evidence in a login bug report for Claude Code**

The appendix of Anthropic's guide "Scaling agentic coding across your organization" models a debugging prompt around a sample Express.js app whose login fails. This is the evidence that the prompt hands to Claude Code.

*The symptom.* Five numbered steps lead from starting the app to seeing the failure. A successful login should end in a redirect with status 200, but the actual result is status 500 and a user still on the login page.

*The errors.* Three layers are represented. The full server stack trace starts at `userController.js:45`. The browser console reports `POST http://localhost:3000/api/auth/login 500 (Internal Server Error)`. The database logs show `password authentication failed for user "myapp_user"` and `relation "users" does not exist`.

*The files.* The prompt pastes `controllers/userController.js`, with a comment marking the failing line:

```javascript
// Generate JWT token - LINE 45 WHERE ERROR OCCURS
const token = jwt.sign(
  { userId: user.id, email: user.email },
  process.env.JWT_SECRET,
  { expiresIn: '24h' }
);
```

Alongside it come `config/database.js`, the current `.env` file and the schema of the `users` table.

*The history.* The problem began after the developer ran `npm update` that morning. Attempts so far include restarting PostgreSQL, checking the credentials manually with `psql`, confirming that the users table exists and has data, clearing the npm cache and reinstalling `node_modules`, and rolling back to the previous git commit, after which the issue persisted.

*The request.* The prompt ends: "Please help identify the root cause and provide a fix that addresses both the database connection issue and any potential problems in the authentication flow."